**A `null` attestation that needs no action**

When the Compliance API's Security posture endpoint returns `attestation` as `null`, look at the newest stored activity for that control. Nothing stored, or a `cleared` activity, agrees with it, unless the entry is `failed` with `current_value` `null`. A `lapsed` activity agrees for `completed`, `control_failed`, and `accepted_risk`. Only the accepted risk may also remain visible, showing the earlier activity's time and a `state` of `setting_changed` or `check_passing`. The daily comparison calls each of these agreements a Match.